Claude Sonnet 4.6, Claude Sonnet 4.5 and Claude Haiku 4.5 get one system card apiece, meaning a separate document with detailed documentation of each model. The Claude Sonnet 4.6 System Card is at https://www.anthropic.com/claude-sonnet-4-6-system-card. The Claude Sonnet 4.5 System Card is at https://www.anthropic.com/claude-sonnet-4-5-system-card. The Claude Haiku 4.5 System Card is at https://www.anthropic.com/claude-haiku-4-5-system-card.